**Zoom webinar chat in the Meeting SDK: which call reaches the panelists, and which reaches everybody?**

The chat client has a method for each audience. In the Zoom plugin's Meeting SDK webinars reference, an attendee messages all panelists with `chatClient.send(...)`. The call for messaging everyone is `chatClient.sendToAll(...)`, and it applies only if that is allowed.

```javascript
const chatClient = client.getChatClient();

// Send to panelists (attendee)
await chatClient.send('Question about pricing', /* to all panelists */);

// Send to everyone (if allowed)
await chatClient.sendToAll('Hello everyone!');
```

To read the webinar's chat permissions, call `chatClient.getPrivilege()`. It returns 1 for no one, 2 for host and panelists only, 3 for everyone publicly, and 4 for everyone publicly and privately.